# Worked example: a Claude Code plugin after moving to prompt hooks

The hook migration guide in the plugin-dev toolkit (hook-development skill, anthropics/claude-plugins-official) follows a sample plugin, `my-plugin/`, through a complete migration. The plugin starts with `.claude-plugin/plugin.json`, `hooks/hooks.json`, and three scripts in `scripts/`: `validate-bash.sh`, `validate-write.sh` and `check-tests.sh`.

After the migration, `hooks/hooks.json` uses prompt hooks, which express their checks as natural-language text in place of script calls. The three scripts move into `scripts/archive/`; deleting them is the alternative. The updated file reads:

```json
{
  "PreToolUse": [
    {
      "matcher": "Bash",
      "hooks": [
        {
          "type": "prompt",
          "prompt": "Validate bash command safety: destructive ops, privilege escalation, network access"
        }
      ]
    },
    {
      "matcher": "Write|Edit",
      "hooks": [
        {
          "type": "prompt",
          "prompt": "Validate file write safety: system paths, credentials, path traversal, content secrets"
        }
      ]
    }
  ],
  "Stop": [
    {
      "matcher": "*",
      "hooks": [
        {
          "type": "prompt",
          "prompt": "Verify tests were run if code was modified"
        }
      ]
    }
  ]
}
```

Two entries sit under the `PreToolUse` event. The `Bash` entry names three concerns: destructive operations, privilege escalation and network access. The `Write|Edit` entry names four: system paths, credentials, path traversal and secrets in content. A third entry sits under the `Stop` event with the matcher `*`, and its prompt asks for verification that tests were run if code was modified. All three hooks have `"type": "prompt"`.

The guide labels the result "Simpler, more maintainable, more powerful." Its conclusion makes a similar claim for plugins generally, that prompt-based hooks make them more maintainable, flexible and powerful, while reserving command hooks for deterministic checks and external tool integration.